Five minutes is the lifetime that Claude API prompt caching assigns when a request gives no explicit duration. A developer gets it by marking content with only the `type` field, shown below in TypeScript, and leaving `ttl` out.

```typescript
cache_control: { type: "ephemeral" }
```

This 5-minute figure is the default time-to-live (TTL) for an `ephemeral` cache entry, and it holds unless the `cache_control` object sets a `ttl` value.